**Help desk ticket: "Make sure this contractor can't get back into Claude"**

**Request.** A manager writes that a contractor's engagement has ended. A colleague already ran the Admin API's beta sign-out call for the contractor's Claude Enterprise membership, and the manager wants confirmation that access is closed. The organization requires single sign-on.

**Reply from IT.**

Access isn't closed yet. Signing a member out everywhere leaves their seat and role intact, and they can sign in again immediately. Blocking them means removing them from the organization or, because we require single sign-on, disabling their account in our identity provider.

We plan to do both, for two reasons. A disabled identity provider account can't start new sign-ins, but the contractor would remain in our member list. A removal with that account still active might not last, since automatic provisioning can add the person back at their next sign-in.

Where the removal happens depends on configuration. If the identity provider manages membership through SCIM, the Admin API answers removals with 400, and the member can be removed only in the identity provider. Role updates face a similar 400 under advanced SSO or advanced SCIM provisioning.

Afterward we will review the list with the Python SDK and a key that has `read:members`:

```python
client = anthropic.Anthropic()

for user in client.organization.users.list(limit=20):
    print(f"{user.id}: {user.email} ({user.role})")
```

This calls `GET /v1/organizations/users`, which puts the most recently added members first. To read one record, `client.organization.users.retrieve(user_id)` calls `GET /v1/organizations/users/{user_id}` with the same scope.